Before asking Claude about a customer's contract in Slack, renewals specialist Kenji wants to know whether it can reach the company's CRM from this channel at all. So far he has been guessing, posting test questions and judging from the replies.

Claude Tag, Claude in Slack, reaches outside tools through connections. A connection is a tool that an admin linked for the channel, and each one adds a category of work, such as pulling account state or looking things up in docs. Kenji can find out directly by posting this in the channel:

```
@Claude what can you access from this channel?
```

The reply shows which connections the channel has. If the one he needs is missing, such as Salesforce or HubSpot for account questions, an admin can add it.